Moving a new capability from prototype to production takes the team at the investment bank OffDeal very little time, "almost overnight" in the words of Anthropic's case study of the firm. The team builds its prototypes in Claude Code. The stated reason for the short path is that the prototyping environment and the production environment share one SDK, the Claude Agent SDK, on which OffDeal's agent Archie is built.